Picking a model for an agent that should reason after tool results leaves twenty options on Claude Platform. Two of them, `claude-haiku-4-5-20251001` and `claude-opus-4-5-20251101`, work only with a beta plus the deprecated extended thinking. The other eighteen are `claude-sonnet-4-6`, `claude-opus-4-6`, `claude-opus-4-7`, `claude-opus-4-8`, `claude-haiku-5-5`, `claude-sonnet-5`, `claude-sonnet-5-5`, `claude-sonnet-5-6`, `claude-opus-5`, `claude-opus-5-5`, `claude-opus-5-6`, `claude-mythos-preview`, `claude-mythos-5`, `claude-fable-5`, `claude-mythos-5-1`, `claude-fable-5-1`, `claude-mythos-5-2`, and `claude-fable-5-2`. The capability they all support is called interleaved thinking.